**Q: Am I right that the scripts under `examples/` in anthropic-sdk-typescript load the built SDK, so I have to build before running one?**

Yes. An example in the Anthropic SDK for TypeScript repository imports the package by name, and the package's name is `@anthropic-ai/sdk`. The repository's CONTRIBUTING.md explains that this import "resolves to the built output, so build first." The built output is what `pnpm build` writes to the `dist/` directory, so the order is build, then run:

```sh
$ pnpm build
$ node examples/<your-example>.ts
```

Node.js 22.18 or later runs TypeScript files directly, as the second command does.